Whether Claude's reasoning before an answer fits a no-retention arrangement has a qualified answer: the feature is eligible, but not without limits on every model. Models classed as Covered Models are subject to restrictions, so the model in use matters. In Claude Platform's terms, thinking has the status "eligible" for zero data retention, abbreviated ZDR, with the Covered Models restrictions attached to that status.